`role_ids`, `rbac_group_id` and `display_name` are the RBAC response fields to read on API version `2026-10-21` of Anthropic's Admin API. RBAC groups return `role_ids` in place of `roles` on create, list, retrieve and update. RBAC group members return `rbac_group_id` in place of `group_id` on list, add and remove. RBAC roles return `display_name` in place of `name` on list and retrieve. The old fields are omitted without an error.